After her script changes a plugin collection's installation default, Hana wants to log which collection was changed and what value it now holds.

The response from the Claude API's Update Plugin Marketplace endpoint (`POST /v1/organizations/plugin_marketplaces/{marketplace_id}`) gives her that. It returns a `PluginMarketplace` object, and an example 200 response looks like this:

```json
{
  "id": "marketplace_01HxQ3v9KpZ2mTn8RwLc4Ys7",
  "created_at": "2026-03-14T09:26:53.589793Z",
  "default_installation_preference": "auto_install",
  "last_sync_ended_at": "2026-03-14T09:26:53.589793Z",
  "last_sync_read_sha": "9fceb02d0ae598e95dc970b74767f19372d61af8",
  "name": "engineering-tools",
  "owner": {"type": "organization"},
  "source": "directory",
  "sync_status": "success",
  "type": "plugin_marketplace"
}
```

Hana logs `id`, `name` and `default_installation_preference`. The example also carries the creation time in `created_at`, three sync fields (`last_sync_ended_at`, `last_sync_read_sha` and `sync_status`), plus `owner`, `source` and `type`. Her employer can make the call because it is a Claude Enterprise organization. The Plugins API is closed to Claude Platform (Claude Console) organizations and to those with HIPAA readiness enabled.